**The Memories (Amazon Bedrock) beta API: an overview**

The Claude platform docs include a beta API reference titled Memories (Amazon Bedrock). It covers the memories held within a memory store, and it names five operations on them: Create a Memory, List Memories, Retrieve a Memory, Update a Memory and Delete a Memory.

Every one of the five shares a common path prefix:

```
/anthropic/v1/memory_stores/{memory_store_id}/memories
```

The prefix contains one placeholder, `{memory_store_id}`, which identifies the memory store being addressed. Because the placeholder appears in all five paths, a memory in this API is always reached through its store.

Two operations use the prefix with nothing appended. Sending POST to `/anthropic/v1/memory_stores/{memory_store_id}/memories` creates a memory. Sending GET to that identical path lists the memories in the store. The URL does not distinguish these two calls; the HTTP method does.

The remaining operations act on one memory and extend the prefix with a second placeholder, `{memory_id}`. Retrieval shows the pattern: a GET request to `/anthropic/v1/memory_stores/{memory_store_id}/memories/{memory_id}` fetches a single memory.

GET therefore appears at both levels of the API. On the shorter path it is List Memories, and on the longer path it is Retrieve a Memory. The presence of `{memory_id}` at the end of the URL decides which of the two a client is calling.